**Commerce Layer Metrics (Claude marketplace plugin)**

Commerce Layer Metrics is a plugin with a listing in the Claude marketplace. What it provides is the Commerce Layer Metrics MCP server, and the listing carries an "Add to Claude" link through which users can add that server to Claude. The server is described as a local one, named the Metrics Local MCP Server, and its tools work against the Commerce Layer Metrics API, documented at docs.commercelayer.io/metrics.